**Verifying the MCP servers that a Claude Code plugin declares**

A Claude Code plugin can declare an MCP server inline in its `plugin.json` manifest, in a separate `.json` file that the `mcpServers` key names, or in `.mcp.json`. Wherever the entry is written, an author on Claude Code v2.1.281 or later can have it checked with the same shell command that validates the manifest. That command is `claude plugin validate`, run against the plugin directory:

```bash
claude plugin validate ./my-plugin
```